**Q: My understanding is that Anthropic's browser-use-demo doesn't need exact pixel positions to hit a button, because it can point at the element itself. Have I got that right?**

Yes. In the browser-use-demo from Anthropic's claude-quickstarts repository, JavaScript utilities generate `ref` identifiers, which are references to individual elements on the page. An action can name an element by its `ref` instead of giving a pixel position. The README presents this as a core pattern: refs give reliable element targeting across screen sizes and replace brittle pixel coordinates, which break when windows resize. Coordinates have not been removed, though, since the demo's mouse actions accept either a `ref` or a `coordinate`. The demo's JavaScript utilities for DOM extraction and element finding are kept in `browser_use_demo/browser_tool_utils/`.